A data platform engineer has a task too sprawling for one assistant working alone. He wants it split among many helpers, with some checking the others, but he doesn't want to design that arrangement by hand.

Boris Cherny, creator of Claude Code, described a dynamic workflow for such cases in the Ramp episode of Office Hours with Boris Cherny. In a dynamic workflow, Claude has a bunch of subagents that it orchestrates. They are executed in parallel or serially, and more rounds of adversarial verification might be added, or whatever the task seems to need. Speaking of Fable, Cherny said starting one takes a short instruction:

```
use a workflow
```

He called dynamic workflows "a new form of test time compute," the term he also uses for the settings that cap how much thinking the model can use.